**Project folders in Chat (Claude Desktop on 3P)**

Project folders are the folders added to a project in Claude Desktop. In Chat, the surface for quick questions and drafting in Claude Desktop on third-party (3P), a conversation inside a project gives Claude read-only access to them. Claude can list the files and read them, but it cannot change them. An administrator who sets `allowedWorkspaceFolders` narrows this access, because the list also limits which of a project's folders Claude reads.